Three API calls are compulsory when Claude onboards wallets into Tres Finance: fetching the schema, checking for existing wallets and running the batch mutation. Neither saving time nor an obvious-looking outcome justifies leaving one out, and if Claude catches itself about to skip a step, it is instructed to stop and execute it first. Merging or reordering steps is also ruled out, and each must be confirmed complete before the next. These instructions form the execution rule of tres-wallets-upload, a skill in the TRES Finance plugin for Claude Code.